Inference hooks, the Claude Enterprise feature that asks an organization's AI security server to allow or deny requests, also apply in voice mode. Prompts and tool calls from voice are sent to the server's endpoint, but a small share of tool calls isn't, so the hooks shouldn't be the only control for voice. When the endpoint denies a request in voice mode, the voice call usually ends with a general error message. The deny reason isn't shown to the user.